Farida, auditing storage access at a hospitality company, found that Claude could read a resource's IAM policy from Slack but was refused when asked to change it.

The difference comes from **Block requests that mint new credentials**, a default-on setting for Google Cloud identities in Claude Tag's federated agent access. On services it doesn't refuse entirely, the block matches method names (current behavior, may change). It refuses methods that return a credential or signature, such as `generate`, `refresh`, `exchange`, `fetch`, or `acquire` methods ending in `Token`, `Key`, `Secret`, or `Password`. It also refuses signing methods like `signJwt` and `signBlob`, `setIamPolicy` on any resource, and Compute Engine `setMetadata`.

On those services, reads such as `getIamPolicy`, `testIamPermissions`, and `tokeninfo` pass, as does Bigtable's `generateConsistencyToken`, which returns no credential. Farida's read was `getIamPolicy`, and her change was `setIamPolicy`.